`API_TIMEOUT_MS`, the Claude Code variable for the time in milliseconds an API request attempt has to receive response headers, also bounds non-streaming requests. When you set a positive value, each non-streaming attempt must finish within that time. A value of `0` removes the limit and needs Claude Code v2.1.305 or later. Even at `0`, a non-streaming attempt in a local session times out after 300 seconds.